**How do I control the auto-resume limits in the Anthropic Ruby SDK, and can I change them for a single call?**

`BetaAutoResumeMiddleware` (beta), which continues turns that stop early, takes `max_resumes`, `should_resume`, or both. `max_resumes` is the most times one turn is resumed, and `should_resume` is called each time to decide. A turn that hits the limit is returned as it is.

For different limits on one call, add another instance; the last one added applies:

```ruby
client.beta.messages.create(
  model: "claude-sonnet-5-6",
  max_tokens: 1024,
  messages: [{role: :user, content: "Write a long story."}],
  request_options: {middleware: [Anthropic::BetaAutoResumeMiddleware.new(max_resumes: 5)]}
)
```

To switch it off for one call, pass `resumption: {type: :disabled}`.